**Exit code `11` of the MCP Inspector CLI**

Exit code `11` means the MCP server answered the MCP Inspector CLI with HTTP 429. The JSON error envelope on stderr has `rate_limited` as its `code` and also carries `method`. When the server sent a `Retry-After` header that parses, the envelope adds `retryAfter`, which is the header as sent, and `retryAfterMs`.